# Review Comments on a Team's Claude Code Cheat Sheet

A teammate proposed this onboarding snippet for a project that calls the Claude API:

```
/buddy                                  # desk pet
/code-review --comment                  # applies the fixes
/config autoContinueAtUsageLimit=true   # set this from your phone
/claude-api optimize                    # reduce spend
```

**Line 1: delete it.** Claude Code has removed `/buddy`. Through January 3, 2027 UTC it hatched a virtual pet beside the message box.

**Line 2: the flag and the comment disagree.** In the `/code-review` skill, which checks code for correctness bugs, `--comment` posts the findings on the GitHub PR or GitLab merge request. The flag that has Claude apply them is `--fix`. The sheet could also list `--include-nits`, `--include-pre-existing`, and `--max-findings n|all|default`.

**Line 3: this will not work.** The `key=value` form of `/config` does run from the Claude mobile app via Remote Control and in non-interactive mode (`-p`). It cannot turn on a setting that needs your confirmation in the panel, and `autoContinueAtUsageLimit` is such a setting. Tell readers to open the Settings interface with plain `/config`.

**Line 4: `optimize` is not a subcommand.** The `/claude-api` skill loads Claude API and Managed Agents reference material for the project's language. Its subcommands are `cost-optimize`, `latency-optimize`, `prompt-audit`, `harness-audit`, `build-eval`, `hillclimb`, `migrate`, `upgrade`, `api-version`, `preserved-thinking-migration`, `managed-agents-onboard`, and `managed-agents-secure`.

Suggested replacement:

```
/code-review --fix
/code-review --comment 1234
/config
/claude-api cost-optimize
```